**Odd one: my check for `credential-exposure` on plugin scans quit firing after an SDK upgrade, and Ruby raised nothing at all. Why?**

The value changed spelling. In Anthropic Ruby SDK 2.21.0, released on 2026-12-14, the plugin field `content_scan.reason` became an enum, and its values went from kebab-case (words joined by hyphens) to snake_case (words joined by underscores). The value `credential-exposure` became `credential_exposure`.

Code that compares against the old strings stops matching, with no error, which explains the silence you saw. Search your code for every comparison against `content_scan.reason` and switch each hyphenated value to its underscore form.